Sanjay set Opus as the starting model for his whole Claude Enterprise organization, yet some members who leave Claude Code on Default get Sonnet. A colleague had earlier deployed these managed settings:

```json
{
  "availableModels": ["sonnet", "haiku"],
  "enforceAvailableModels": true
}
```

An organization default model (Claude Code v2.1.196 or later) must pass restriction checks before Claude Code adopts it. With the default prefix matching and `enforceAvailableModels` set, a default that falls outside the `availableModels` allowlist is remapped to a model on the list, if the member can use one. Opus isn't listed here.

Another check concerns access. An organization default that the organization has restricted, or that is unavailable for the member's account, is skipped. The Default option can then take another role default or the organization-wide default, and otherwise resolves as if no organization default existed. Defaults blocked by `deniedModels` or an `"exact"` list follow separate version-blocking rules.